`warn-sensitive-files` is an example rule that ships with the hookify plugin in Anthropic's GitHub repository anthropics/claude-plugins-official. Its definition lives in the file plugins/hookify/examples/sensitive-files-warning.local.md. Hookify lets users create custom hooks by writing lightweight markdown configuration files instead of editing `hooks.json` files, and each file defines a pattern to watch for and a message to show when that pattern matches. This particular rule shows a warning when a file that may contain sensitive data is edited.